`system` holds the system prompt of a Claude Managed Agents agent, the text that defines how the agent behaves, and it accepts up to 100K characters. Its companion `skills` is an array of up to 500 entries that supply customized best-practices context with progressive disclosure. Both are optional fields of `agents.create()`. A short prompt in the TypeScript SDK looks like this:

```ts
const agent = await client.beta.agents.create({
  name: "Coding Assistant",
  model: "claude-opus-5-6",
  system: "You are a helpful coding agent.",
});
```